The Data retention page in the Claude Console is where you collect the Terraform file for a Google Cloud bucket that you registered through the Admin API for Enterprise Frontier Safeguards (beta) customer-owned storage.

1. Confirm you're in the Anthropic organization that registered the bucket, and select **Organization** at the top.
2. Beside the bucket, click **Finish setup**.
3. Choose **Terraform** and type your Google Cloud project's ID.
4. Download `customer-bucket-setup-gcs.tf` into an empty folder, then run the setup commands from there.